An estimator is pricing a customer's job and finds that one operation, a plating step, has to be done outside the plant. He needs a supplier's price for it and wonders whether a quote in progress can be the starting point for a sourcing round.

It can. The `supplier-quote-request` skill in Claude for Manufacturing accepts three kinds of trigger:

- a direct request to source a part
- a supplier-caused nonconformance flag from the `root-cause-capa` skill, provided that the flag is approved
- an outside process or bought-in item on a quote, coming from the `quote-build` skill, the `rfq-to-quote` skill or the estimator

His case is the third. That trigger is given as the inquiry reference, the line and the operation, so he identifies the customer inquiry, the quote line and the plating step.